# Design note: folders, worktrees and hooks in Claude Code 2.1.361

A git worktree is an additional working folder attached to the same repository. Claude Code can work in one, and a project's settings, including its hooks, can be affected by which folder a session is in. Three additions in Claude Code 2.1.361 (January 6, 2027) dealt with this relationship.

**Settings files that git doesn't track.** A project's `.claude/settings.json` may be git-ignored or untracked. The release added a warning, shown at start-up, for when a `--worktree` session can't run the hooks of such a file. The user learns at the beginning of the session that those hooks aren't running.

**Projects that change path.** A similar loss can come from moving or renaming the project folder, which can make settings such as its hooks stop applying. Claude Code 2.1.361 added a warning here too, and this one carries its remedy: the `/cd` command that restores the settings.

**Worktrees in other locations.** In the terminal, Claude Code prompts before entering a git worktree that lies outside `.claude/worktrees/`. The release added a "don't ask again" option to that prompt, which suits someone who keeps worktrees elsewhere on purpose.

The first two additions report something that would otherwise be easy to miss, namely hooks or settings that aren't in effect. The third lets the user switch off a question that they have already answered.